**Q: What governance issues should I expect when a big company adopts Claude Code?**

Anthropic's May 2026 article on Claude Code in large codebases says governance questions come up early in large organizations, especially those in regulated industries. It gives three examples. The first is control: who decides which skills (packaged instructions for specific task types) and plugins (bundled skills, hooks and MCP configs) are available. The second is duplication, meaning how to stop thousands of engineers from independently rebuilding the same thing. The third concerns review: how to make sure AI-generated code goes through the same review process as human-generated code.